`inferenceVertexOAuthLoginHint` is a managed configuration key that Claude Desktop v1.12603.1 (2026-06-11) added for third-party (3P) deployments. It pre-fills the Google account chooser that a user sees when signing in to Vertex AI. The key was introduced so that users in organizations federated to a third-party identity provider would land on the right account automatically.